**Q: Major vs. minor deviation in Anthropic's clinical-trial-protocol skill: where's the line?**

The line depends on what the deviation affects. In the clinical-trial-protocol skill from Anthropic's life-sciences repository, a protocol deviation is major if it affects participant safety, rights or welfare, or if it affects data integrity or study results. The skill's examples of major deviations are enrolling an ineligible participant, administering the wrong dose, failing to obtain informed consent, and failing to report a serious adverse event (SAE).

A minor deviation has no effect on safety, rights or data integrity. Two examples are given: a minor documentation error, and a visit conducted outside its window. The visit example carries a condition, since the skill lists it as minor only "if clinically acceptable."